A feedback loop and a verifier subagent are different things in Anthropic's AI-native SDLC playbook, which warns against confusing them. The feedback loop is Claude's means of checking its own work, and it runs through the whole task as many times as the work requires. The verifier subagent is one way to package the final check. It runs in a fresh context window once the session believes the work is done, so its verdict is not colored by the assumptions that produced the code.